# Pre-launch checklist: a streaming travel assistant with two strict tools

Use this list before shipping a Python agent that streams Claude API responses and relies on strict tool use (`"strict": True`, which holds tool inputs to a JSON Schema). The assistant passes these tools to `client.messages.create`:

```python
tools=[
    {
        "name": "search_flights",
        "strict": True,
        "input_schema": {
            "type": "object",
            "properties": {
                "origin": {"type": "string"},
                "destination": {"type": "string"},
                "departure_date": {"type": "string", "format": "date"},
                "travelers": {"type": "integer", "enum": [1, 2, 3, 4, 5, 6]},
            },
            "required": ["origin", "destination", "departure_date"],
            "additionalProperties": False,
        },
    },
    {
        "name": "search_hotels",
        "strict": True,
        "input_schema": {
            "type": "object",
            "properties": {
                "city": {"type": "string"},
                "check_in": {"type": "string", "format": "date"},
                "guests": {"type": "integer", "enum": [1, 2, 3, 4]},
            },
            "required": ["city", "check_in"],
            "additionalProperties": False,
        },
    },
]
```

**Definitions**
- [ ] Both tools appear in the same request, and each one carries its own `strict` flag.
- [ ] Every tool has a separate `input_schema`, `required` list and `"additionalProperties": False`.

**Display**
- [ ] The interface works when input trickles in parameter by parameter.
- [ ] It also works when the full input shows up only as the call ends, which is what happens with a JSON output format or under Inference hooks.

**Execution**
- [ ] No search runs until the stream has delivered `message_stop` with the stop reason `tool_use`.
- [ ] Any other stop, or an `error` event, blocks every call. If `search_flights` closed and `search_hotels` broke off, the flight search isn't safe to run either.

**Conversation history**
- [ ] The code recognizes an unfinished call: a final `tool_use` block with cut-off input, no `content_block_stop` event, and nothing after it.
- [ ] That open block is never included in the next request.